Establishing when an incident began, how large it is and how far it reaches requires live metrics. An investigation without them is limited to the text of the alert and cannot determine onset, magnitude or scope. For this reason the claude-tag-oncall README, which documents an oncall plugin for @Claude in Slack, describes a monitoring connector as "extremely important, not a nice-to-have", even though the plugin can start with no tools connected. Without that connector, the README says, live metric access does not exist at all.